The Clangd LSP plugin integrates clangd, the official LLVM/Clang language server, into Claude Code, and its marketplace listing names four key features. The first is code intelligence with IntelliSense and symbol navigation. The second is real-time diagnostics and linting, and the third is automatic code formatting. The last is background indexing, which the listing says is there for improved performance on large codebases.